**Our team is on Claude Team and nobody can move files to or from connected apps. Is that a bug?**

Probably not. File transfers with connectors are a beta feature, and on Claude Team and Enterprise plans they stay off until an Owner or Primary Owner turns them on. Connectors are the links that let Claude access your apps and services.

An Owner or Primary Owner goes to the File transfers setting, where there are two separate options: "File uploads to connectors" and "File downloads from connectors." They can turn on one of them or both. If your team only needs to download files from connectors, the Owner can enable that option and leave uploads off.